A growth section followed by a review section followed by a competitor section, with no sentence tying them together, counts as a failed result for the weekly growth briefing in Anthropic's Small Business plugin. What the owner should receive instead is one brief in which the three parts are merged, closing with three actions. That standard comes from the marketing-monday skill, which tells Claude that three reports stapled together are not the deliverable.